The Anthropic account team handles transfers of linked cloud accounts and projects between organizations. For Claude user profiles, a link joins an AWS account on Amazon Bedrock, or a Google Cloud project on Claude Models on Google Cloud (Google managed), to the organization that creates those profiles. You can't remove a link on your own, and the Verification Portal refuses anything already linked to another organization, so a move can't be done from the portal alone.